The status of fine-grained tool streaming, which streams tool input with no server-side buffering or JSON validation, is stable on each of these platforms: the Claude API, Amazon Bedrock, Amazon Bedrock (bedrock-runtime), Claude Platform on AWS, Claude Models on Google Cloud (Anthropic managed), Claude Models on Google Cloud (Google managed) and Microsoft Foundry. The feature is eligible for zero data retention (ZDR), although restrictions apply to Covered Models.